**Q: Once ai-governance-legal is installed, the weekly policy sweep runs by itself, right?**

No. The sweep in the policy-monitor skill, which scans saved outputs for drift between AI practice and the AI policy, is designed to recur weekly. Scheduled execution, however, requires a scheduled-tasks integration that is not bundled with the AI Governance plugin. You set a recurring reminder in your own scheduler to run this command each week:

```
/ai-governance-legal:policy-monitor
```

After a sweep, the **Last policy sweep** and **gaps_found** fields in `## Outputs` are updated only once the human has acknowledged the sweep results. Those fields live in `~/.claude/plugins/config/claude-for-legal/ai-governance-legal/CLAUDE.md`.